**Placeholder text for a coding assistant's input box**

*We ship a small coding assistant on the Claude API with the text editor tool enabled. Users mostly type things like "Can you fix my code?" What should we nudge them to write?*

Encourage them to say which files to examine or which issue to address. The text editor tool (`str_replace_based_edit_tool`) lets a model such as `claude-opus-5-6` view and modify files, and clear context helps it identify the right files and make appropriate changes.

"Can you fix my code?" is the less helpful kind of prompt. A better one reads: "There's a syntax error in my primes.py file that prevents it from running. Can you fix it?" That version names the file, the type of problem and its symptom, which makes it a good pattern for your placeholder text.